Three conditions must hold before a C# client executes a custom tool call that it allowed in Claude Managed Agents (beta). The server's echo of the confirmation has been processed, the call is still in the client's `approved` dictionary, and the echo says `"allow"`. The wait exists because a confirmation that is merely queued may yet be dropped. The echo is a `BetaManagedAgentsUserToolConfirmationEvent`, and its `ProcessedAt`, `ToolUseID` and `Result` supply the three checks. `Run` is your function that executes the tool and reports its result.

```csharp
switch (e.Value)
{
    case BetaManagedAgentsUserToolConfirmationEvent echo when echo.ProcessedAt != null:
        if (approved.Remove(echo.ToolUseID, out var confirmed) && echo.Result == "allow") await Run(confirmed);
        break;
}
```